**Federation rule endpoints in the Claude API: authentication**

`/v1/organizations/federation_rules` is the base path for the federation rule endpoints among the Claude API's Organization endpoints. The group includes the rule workspace endpoints, which add, list and remove a rule's workspaces. Each request must carry an OAuth access token that has the `org:admin` scope, issued either by a workload identity federation rule or by logging in with:

```
ant auth login --scope org:admin
```

None of the rule endpoints accepts an Admin API key.